Right after you create an OAuth app for Sign in with Claude (beta), you can sign in to it with your own Claude account, but a stranger can't. Two rules explain the difference. A newly created app is in testing, which restricts sign-in to its test users, and whoever created the app counts as a test user automatically. A person who isn't a test user sees a message that the app is in testing.